The eval-audit-and-sweep skill is a Claude Code skill from the "Picking the Right Model" workshop at the Code with Claude conference, kept in the `rightmodel` folder of the anthropics/cwc-workshops repository. Its Phase 2 reference, `references/sweep.md`, is a framework-agnostic guide to parameter sweeps. It asks which (model, parameters) cell gives the best quality per dollar and per second for a given task. Harness-specific details live in companion files, such as `tau2-bench.md` for Sierra's tau2-bench. The guide argues that the answer is almost never "the biggest model with everything turned on," and that the only way to know is to measure.